**Q: Evaluation-driven development for Claude Agent Skills: what are the steps?**

There are five, and the Skill's instructions don't get written until the fourth:

1. **Identify gaps.** Run Claude on representative tasks with no Skill, and document the specific failures or missing context.
2. **Create evaluations.** Build three scenarios that test those gaps.
3. **Establish a baseline.** Measure how Claude performs without the Skill.
4. **Write minimal instructions.** Add just enough content to address the gaps and pass the evaluations.
5. **Iterate.** Run the evaluations, compare the results against the baseline, and refine.

The baseline is your comparison point: it records performance before the Skill existed, so later runs show what the Skill changed.